# Decision guide: when to open the QC guidelines file

The single-cell-rna-qc skill, part of the bio-research plugin in Anthropic's knowledge-work-plugins repository, handles quality control (QC) of single-cell RNA-seq data. It includes a reference file, `references/scverse_qc_guidelines.md`. Claude is told to load that file in two situations: when users need a deeper understanding of the methodology, and when QC issues need troubleshooting. Some common questions have a short answer in the skill's best practices and a longer one in the file.

**Why did filtering keep most of the cells?** That outcome is intended. The skill advises permissive filtering, and its default thresholds retain most cells so that rare populations are not lost. The reference file covers when and how to adjust filtering parameters.

**Which prefix marks mitochondrial genes?** It depends on the species: MT- for human and mt- for mouse. The skill advises checking gene annotations for this reason, and the reference file has species-specific considerations for gene annotations.

**Why use MAD-based thresholds?** MAD stands for median absolute deviation, the basis of the skill's outlier detection. The reference file gives the rationale for these thresholds and explains why they are better than fixed cutoffs.

**What does a given metric mean?** The file explains each QC metric in detail and says why it matters.

**How should a plot be read?** Guidelines in the file cover the interpretation of histograms, violin plots and scatter plots.

**What about ambient RNA or doublets?** The file treats ambient RNA correction and doublet detection as advanced QC considerations.